**One pod, one client; one host, one client**

Sizing a Claude Enterprise MCP tunnel is a matter of counting to three. A Helm pod contributes one tunnel client, and a Docker Compose host that you add contributes one too. The sum over every install of the tunnel must not go above three. Hosts always count as one each, so the number you adjust is on the Helm side: the value `gateway.replicaCount`, which is 2 unless you change it.